A newsroom developer has a working function that searches coverage of a company, and she needs the model to know what it is called, when to reach for it and what inputs it takes. She has started writing JSON Schema by hand. The Python Claude Agent SDK makes that unnecessary: a custom tool is an async function decorated with `@tool`, which takes three arguments.

```python
@tool(
    "search_company_news",
    "Search recent news coverage about...",
    {"company": str, "topic": str},
)
async def search_company_news(args: dict) -> dict:
    return {"content": [{"type": "text", "text": "..."}]}
```

The first argument is the name the model sees. The second is a description that tells the model when to use the tool, so she writes it with the model as its reader. The third is the input schema, a plain mapping of field names to Python types, which is auto-converted to JSON Schema.